**Q: I need a Notion query that combines several conditions and returns the most recently edited rows first. What's the syntax, and how deep can I nest?**

Wrap the conditions in a compound filter, which can be nested to two levels. The Notion API reference in the notion-api skill of Anthropic's claude-tag-plugins repository gives two forms, `{"and": [c1, c2, ...]}` and `{"or": [c1, c2, ...]}`, where `c1` and `c2` stand for individual conditions.

Sorts are an array, keyed by a property or by a timestamp. For the most recently edited first, use:

```json
[{"timestamp": "last_edited_time", "direction": "descending"}]
```

To sort by a column, use:

```json
[{"property": "Name", "direction": "ascending"}]
```

These go in the `filter` and `sorts` fields of the body of `POST /data_sources/{id}/query`.